A bike-shop support bot opens every conversation on Claude Haiku 5.5 and escalates tricky warranty questions to a stronger model. The developer wants the stronger model to see what the first one had already worked out and needs a list of safe escalation targets.

That earlier work lives in `thinking` blocks, which the client replays with the message history. The API passes a block on only when the receiving model can read blocks from the model that produced it. Besides Claude Haiku 5.5 itself, exactly six models read its blocks:

- Claude Opus 5.5
- Claude Sonnet 5.5
- Claude Fable 5.2
- Claude Mythos 5.2
- Claude Opus 5.6
- Claude Sonnet 5.6

No other model does, and the rule is the same on every platform offering both models. Escalating to Claude Fable 5.1 or Claude Opus 5 would succeed, but without the Claude Haiku 5.5 reasoning for that request.